A deployment engineer at a contract research lab schedules an unattended job to erase an old app from decommissioned Windows machines. The next morning every run shows exit code 4, and the program is still installed.

The job ran `claude-science uninstall --purge` against version 0.1.73 or later of the now-closed Claude Science desktop app. In those versions the command asks for a typed `yes` unless `--yes` or `--quiet` is added. With neither flag and no terminal, it exits with code 4 and removes nothing, not even the program. Adding a flag skips the prompt:

```
claude-science uninstall --purge --yes
```

This permanently deletes the default data folder and everything in it, so he should use it only where members' work is meant to be deleted. Versions earlier than 0.1.73 reject `--yes` and remove nothing.